# How to attach a memory store to a Managed Agents session with the `ant` CLI

The "Agents that remember" workshop (Code with Claude 2026, Workshop W3, in anthropics/cwc-workshops) gives a Claude Managed Agent cross-session memory through a memory store, a persistent filesystem-like store that the agent can read from and write to across sessions. The materials are sample code that is not maintained, and the setup script requires an organization opted into the research preview.

**1. Describe the store as a resource.** The object sets `type` to `memory_store` and names a `memory_store_id`. The fields `prompt` and `access` are optional. Here `$MEM` holds the ID of a store created earlier.

```bash
MEM_RESOURCE='{"type":"memory_store","memory_store_id":"'"$MEM"'","prompt":"Track which CwC sessions I have attended, resource links I mention, and anything I flag to follow up on.","access":"read_write"}'
```

**2. Create the session.** Passing the object to `--resource` mounts the store into the session's container, and `jq -r .id` extracts the session ID from the JSON output.

```bash
SES_D=$(ant beta:sessions create --agent "$AGENT" --environment-id "$ENV" \
  --title "Recall test (with memory)" \
  --resource "$MEM_RESOURCE" --format json | jq -r .id)
```

**3. Send a message.**

```bash
ant beta:sessions:events send --session-id "$SES_D" \
  --event '{"type":"user.message","content":[{"type":"text","text":"What features did they announce at the CMA talk? Give me the go link for my notes."}]}'
```

Step 2b of the workshop follows this pattern twice. One session is told about a talk the user attended, and a second session, shown above, is asked to recall it. These are the same write and recall tests that ran earlier without memory, now with one store attached to both sessions. The agent in `$AGENT` and the environment in `$ENV` are reused, so the sessions are the only new objects.